Connectors and integrations give Claude in Claude.ai direct access to a user's tools, such as Google Drive, Gmail, Google Calendar and Slack. Once they are enabled, Claude treats those tools as live data sources, so it is not limited to snippets that the user has pasted into the conversation. This is how Claude gets the context for tasks like consolidating project status into a tracker.